**The `display` setting in the `thinking` parameter (Claude Opus 5)**

`"display": "summarized"` is a setting inside the `thinking` parameter that makes a Claude Opus 5 request return the reasoning text in the API response. The reasoning comes from extended thinking, in which Claude reasons step by step before it answers, and it appears alongside the final text. In a Python SDK call to `client.messages.create`, the argument is written like this:

```python
thinking={"type": "adaptive", "display": "summarized"},
```